Pausing a tool call until the user has been asked a question, supplying a tool call's answer so that the tool never runs, and routing a single request to another model are all possible in Claude Code. Each one means stepping into a tool call or a request as it happens. The feature that does this is a mod, a plugin of JavaScript or TypeScript event handlers that can watch, change, or take over an event.